Priyanka is finishing the monthly Claude limits for her university's administrative staff. Her notes cover every number but not who says yes when someone runs out. She figures the team can sort that out when the first person asks.

In Claude Enterprise, the escalation split should be decided when the spend caps are set, not after the first request lands. It has two parts. First, name the Owner who approves routine requests, and agree on the approval range with the budget owner up front. Second, anything that would move a group cap (the per-member limit a group inherits) or the organization ceiling (the monthly total) is the budget owner's call, with the usage story attached.

Priyanka should write down what gets approved same-day and what goes to the budget owner, then tell staff. Members knowing the loop exists matters more than the exact split.